An operations manager, Yusuf, wants his staff to open web pages inside Claude Desktop on third-party (3P). Before IT switches that on, the firewall team asks him whether the change adds any hostname to their allowlist.

It adds `releases.claude.com`. The feature is the built-in browser, which is turned on when `builtinBrowserEnabled` is set to `true`. The browser performs a site safety check, and that check uses `releases.claude.com`, so the perimeter firewall, the corporate network control over what devices can reach, must allow the host. The traffic is HTTPS on port 443, and a hostname (SNI) rule is sufficient.

Yusuf's team may find the host on the list already: Claude Desktop on 3P also reads its update feed from `releases.claude.com` when `updateViaUpdatesHost` is `true`.